**Which `anthropic-*` headers does Create Skill Version accept, and are they mandatory?**

The Claude API's Create Skill Version endpoint, `POST /v1/skills/{skill_id}/versions`, accepts two: `anthropic-version` and `anthropic-workspace-id`. Both take string values and both are listed as optional. In practice, the curl examples for the Claude API, Claude Platform on AWS, Google Cloud (Anthropic managed) and Microsoft Foundry all send `anthropic-version: 2026-10-21`. Only the Claude Platform on AWS example adds the workspace header, as `anthropic-workspace-id: $ANTHROPIC_AWS_WORKSPACE_ID`. These two headers are separate from the `Content-Type: multipart/form-data` header and the authentication header that each example request also carries.